An answer from a Claude-powered app may read as right and still receive a failing grade in an eval. In other cases the prompt requests one thing while the grading rubric checks for another. More content in the tuned artifact won't resolve either situation. The grader has to be repaired, after which the stored outputs of all variants from earlier rounds are graded again in place. During hill-climbing against a fixed eval, these failures are bucketed as grader disagreement.